Claude for Microsoft 365 can be used by teams in two ways. The first is through add-ins from the Microsoft Marketplace, which put Claude inside Outlook, Excel, PowerPoint and Word. The second is the Microsoft 365 connector, which lets Claude search and analyze content in Outlook, Teams, SharePoint and OneDrive. That connector can be used from chat, from Claude Cowork or from the add-ins.